Run 2 of the Claude Code Migration Kit took place on 2026-06-11 in Claude Code on a developer workstation and ported tinyexpr from C to Rust. tinyexpr is a zlib-licensed C expression parser of ~730 lines with a function-pointer-heavy core. The run was a cold-start test: a non-engineer drove it using only the kit's docs, and the kit's author was firewalled, so every gap in the documentation became a logged finding instead of a question.